**Q: I paste the same code-review instruction into Claude in new conversations several times a week. My guess is that I should make it a Skill. Am I right?**

Yes, that is the signal Anthropic describes. Its "Skills explained" guide of March 5, 2026 says that typing the same prompt repeatedly across multiple conversations means it is time to create a Skill, a folder of instructions, scripts and resources that Claude loads when relevant. One recurring instruction it cites is "review this code for security vulnerabilities using OWASP standards"; another is "format this analysis with executive summary, key findings, and recommendations." Turning such instructions into Skills saves re-explaining the procedure each time and, according to Anthropic, ensures consistent execution.